A developer builds a Claude Managed Agents integration (beta) that replies to tool calls only after a webhook says the agent is waiting. Some calls then go unanswered while the session shows `running`. A likely cause is the use of async tools, whose calls can await an answer without triggering `session.status_idled`. The fix is to watch the event stream and respond to each tool call when it shows up there.